**I assume the accuracy check in the earnings-analysis skill is satisfied if the figures are roughly in line with what the company reported. Correct?**

That is mistaken, because approximate is not enough. The accuracy checks in the quality checklist of the earnings-analysis skill in Anthropic's anthropics/financial-services repository require that numbers match the company's reported results exactly. Four more checks sit beside that one: the math behind estimates and valuation must check out, the ticker, company name and numbers must be free of typos, each chart must match how the text describes it, and the date must be current. All five are to be verified before the earnings update is published.